`session_thread_id` identifies the thread to stop when it is passed with a `user.interrupt`, the event that halts a running agent in Claude Managed Agents. In a multiagent session, supplying it makes the interrupt stop that one thread. Leaving it off changes the scope completely: every non-archived thread is interrupted, including the primary. Targeting the primary thread alone therefore cannot be done by omission.